# Decision guide: getting a conversation out of Claude Code

The first question is who will read the output.

**A person will read it.** Run `/export` in the Claude Code CLI. It opens a menu with two choices: copy the current conversation to the clipboard, or save it as a plain-text file. A filename argument skips the menu and writes straight to that file, and on v2.1.327 or later the file can't already exist. The result is a rendered transcript, meant for human eyes.

**A script will parse it.** Leave `/export` aside and choose a structured interface according to what triggers the script.

| What starts the work | Interface | What you receive |
| :- | :- | :- |
| The script runs Claude once | `claude -p` with `--output-format json` or `stream-json` | Result, session ID, usage, and cost of the non-interactive run, as structured JSON |
| The script has a question for an existing session | `claude -p --resume` with a session ID | The structured response to a follow-up prompt |
| A session event occurs | The `transcript_path` field in the input to hooks and status line commands | The path to the session's transcript file |
| A TypeScript or Python app embeds Claude | Agent SDK | Each message, programmatically |

Suppose you want to paste a debugging conversation into a note for a teammate: `/export` and the clipboard option are enough. A nightly job that records what one run cost needs `claude -p --output-format json`. To keep the transcript whenever a session finishes, a `SessionEnd` hook can archive it, using `transcript_path` to find the file. An application written in Python that displays Claude's messages as they arrive belongs on the Agent SDK.